**Q: Our Inference hooks connection test came back with a verdict, so we're good to check uploaded files too, yes?**

That result doesn't show it. In Inference hooks for Claude Enterprise, **Test connection** sends a synthetic test prompt and no file frame, which is the frame type used for file checks (a beta feature). An allow or deny verdict on the test shows only that your AI security server answered. It says nothing about whether the server inspects file frames, or whether it accepts large request bodies. Confirm both separately, and add your rules for the file frame before you turn on **Check files**.